# Design note: routing MCP task requests behind a load balancer

**Scope.** This note covers MCP servers that implement the Tasks Extension as defined in SEP-2663 (created 2026-04-27, status Final) over the Streamable HTTP transport. SEP-2663 is kept as a record of the accepted design, so later protocol changes appear in the current MCP specification.

**Problem.** A task is a handle for asynchronous work, and it spans several requests. Once the client has a `CreateTaskResult`, the reply that announces a new task, it starts polling `tasks/get` with `params.taskId` and receives a regular task response while the status stays `"working"`. When the work ends, the server stores the final `CallToolResult`, sets the status to `"completed"`, and inlines that tool result in the task's `result` field on the next poll. With several server instances, those polls need to reach the instance that has the task's state.

**Mechanism.** Two headers defined by SEP-2243 describe each request. On `tasks/get`, `tasks/update` and `tasks/cancel`, the client MUST copy `params.taskId` into `Mcp-Name`. `Mcp-Method` carries the JSON-RPC method name. A poll has these headers:

```http
Mcp-Method: tasks/get
Mcp-Name: 786512e2-9e0d-44bd-8f29-789f320fe840
```

The body repeats the same identifier:

```json
{
  "jsonrpc": "2.0",
  "id": 8,
  "method": "tasks/get",
  "params": {
    "taskId": "786512e2-9e0d-44bd-8f29-789f320fe840"
  }
}
```

**Rationale.** With the task ID in `Mcp-Name`, load balancers and other transport intermediaries can send follow-up requests for one task to the instance holding its state. Such routing is typically required for correctness. For the request above, the instance with the stored result returns a task object containing:

```json
"status": "completed",
"result": {
  "content": [{ "type": "text", "text": "Hello, Luca!" }],
  "isError": false
}
```